**Retiring a plugin that people already installed**

A retail chain replaced its stock system, and the old lookup plugin now returns nonsense. Priya, the support lead, has asked store managers twice to uninstall it, and many still have it.

Claude Desktop on 3P, the third-party deployment, lets her stop it centrally through the `plugins` map of an `allowedPluginMarketplaces` entry. The map accepts four values: `available`, `auto_install`, `required` and `not_available`. The last one hides a plugin and stops it for users who have it.

```json
{
  "source": "git",
  "url": "https://git.example.com/stores/plugins.git",
  "installationPreference": "by_plugin",
  "plugins": { "old-stock-lookup": "not_available" }
}
```

Plugins that no name or `*` covers are available, unless the organization's own server marks them. The map requires `installationPreference` at `by_plugin`, and all devices should be updated first, since an older version adds no plugins and keeps those it has.